**Q: After I update a federation rule through the Claude API, where in the response can I see which service account the rule points to?**

Read the `target` object. A federation rule mints an OAuth access token for its resolved target, which is currently always a `service_account` target. The example response of Update Federation Rule (`POST /v1/organizations/federation_rules/{federation_rule_id}`) shows this form:

```json
"target": {
  "service_account_id": "svac_01SDCCSbTxrXDpWc1phhtcfK",
  "type": "service_account",
  "service_account_name": "service_account_name"
}
```

The service account ID in that example begins with `svac_`, and the account's name sits beside it in `service_account_name`. When an update request sets `target`, the whole object is replaced. The referenced service account must exist in your organization, and an invalid reference is rejected with a 400 error.